`allowed_hosts` is the host list of a Claude Managed Agents environment that uses `limited` networking, and it also governs the two web tools in `agent_toolset_20260401`. When a URL's host is not matched by the list, `web_fetch` returns an error result. For `web_search`, results from unmatched hosts are left out. An `allowed_hosts` that lists no hosts at all means that neither tool returns anything useful: no page from `web_fetch` and no search result from `web_search`.